To remove a Safety Case file or team response immediately from your own Amazon S3 bucket for Enterprise Frontier Safeguards (EFS, in beta), delete every version of it. Otherwise, a file that was deleted, replaced, or expired lingers as an earlier version. For a summary, that lasts no more than 3 days. For the other files, it lasts one more full expiry period, the number of days set in `ReviewExpiryDays` (CloudFormation) or `review_expiry_days` (Terraform).